Release day is close for a gardening-calendar iPhone app, and its privacy policy was written before the developer chose Claude Opus 5.6 for the chat feature. The app talks to the Claude API straight from the phone using App Attest, the keyless authentication for genuine iOS and macOS apps.

That model choice calls for an update. Claude Opus 5.6 and Claude Fable 5.2 are examples of Covered Models, which require 30-day data retention. When the app calls one, Anthropic retains the request, including the earlier messages it contains, and the response.

The developer should declare this retention in two places: the App Store privacy details and the app's privacy policy. App Attest itself is used through the Claude for Foundation Models Swift package, which is in beta and requires the OS 27 betas.